**Q: I've worked with plenty of override schemes, so I expect that putting `output_config` on a `fallbacks` entry wipes out the request's `output_config` for that attempt and I need to repeat every setting. True?**

No, the two are combined. In the Claude API's beta Messages API, a `fallbacks` entry names a substitute `model` to try when the requested model declines for policy reasons, and its optional `output_config` field, a `BetaOutputConfig` or null, holds output parameters for that fallback attempt. The API combines the entry's `output_config` with the request's `output_config` one field at a time rather than swapping in the whole object. As with the entry's other overrides (`max_tokens`, `thinking` and `speed`), it applies to that attempt only and is validated as if the request were made to the entry's `model`.